Claude Design is available on six Claude plans: Free, Pro, Max, Ultra, Team, and Enterprise. Anthropic gave this list in the Claude changelog entry of December 14, 2026, which announced that Claude Design is now built into Claude. Since that change, a user can go from an idea to a design within the same Claude conversation.